# Screen-share events in the Zoom Video SDK for Web

An application built on the Zoom Video SDK for Web learns about screen sharing through events on the client object, which it subscribes to with `client.on` and leaves with `client.off`. The screen-share guide in the partner-built Zoom plugin lists seven key events, and they fall into three groups.

The first group reports that sharing has begun or ended. `active-share-change` fires when someone starts or stops sharing and delivers `{ state: 'Active' | 'Inactive', userId }`. Its relative, `peer-share-state-change`, fires when a peer's share state changes and delivers `{ action: 'Start' | 'Stop', userId }`. The field names differ, so a handler reads `state` in one case and `action` in the other.

The second group describes the content of a running share. When the sharer switches to another window or tab, `share-content-change` arrives with `{ userId }`. A change in the share's resolution produces `share-content-dimension-change`, whose payload is `{ width, height, type }`. Sound has its own event, `share-audio-change`, which fires when the share audio state changes and reports `{ state: 'on' | 'off' }`.

The third group concerns permission. A change to the share settings by the host raises `share-privilege-change` with `{ privilege }`. A local user who is forced to stop sharing receives `passively-stop-share`, and its payload is a `PassiveStopShareReason` enum value.

```javascript
client.on('share-content-dimension-change', (payload) => {
  console.log('Share dimension:', payload.width, 'x', payload.height);
});

client.on('passively-stop-share', (payload) => {
  console.log('Forced to stop sharing. Reason:', payload);
});
```